**Before letting files move through a browser that runs elsewhere**

Two conditions decide whether file transfer is appropriate when Claude's browser sits in another container or at a hosted service. Downloads are allowed only if that host has the setup that confines them; otherwise, have the browser refuse. Uploads through `file_upload` require the driver to check paths on the browser's side. In the beta browser toolset for Python and TypeScript, the piece that vets upload paths and document IDs, and controls whether Claude sees download paths, is a custom `BetaFilePolicy`.